`transcripts_expiry_days` sets how many days pass before a transcript expires in an Amazon S3 bucket created by the Terraform file for Claude's Enterprise Frontier Safeguards (EFS). The default is 28, and valid values are whole numbers from 1 to 28. Leave the default in place unless Anthropic supplies another number. Review summaries follow the same number, or `review_expiry_days` (the review file lifetime) when that is shorter. On expiry a transcript turns into a noncurrent version that expires 3 days later; a summary's noncurrent version lasts at most 3 days.